Ten minutes is how long the Anthropic PHP SDK lets a non-streaming request to the Claude API run by default. An application that needs a different limit expresses it in seconds. A client-wide limit of 20 seconds looks like this:

```php
$client = new Client(requestOptions: RequestOptions::with(timeout: 20));
```

For a single call, add the argument `requestOptions: RequestOptions::with(timeout: 60)` to `$client->messages->create()`. The setting in both places is the `timeout` option of `Anthropic\RequestOptions`.